**Plan: archive the Claude Platform workspace today so the user profile delete goes through, then pull the batch results next week. Fine?**

Reverse it. Archiving doesn't delete a workspace's files or message batch results, but afterward you can't download them, and you can't delete them either. Since archiving can't be undone, next week is too late.

Work in this order for each workspace that has the user profile attached:

1. Take out whatever you still need.
2. Delete anything that you have to erase.
3. Archive the workspace, which stops all requests through it.

After every attached workspace is archived, delete the user profile through a workspace that isn't archived.